Wanting to be tidy, the author of a bakery's ordering assistant labels each stock lookup before handing it back to `claude-opus-5-6`. Soon some lookups are followed by a reply with no content at all.

The label is a likely cause. In the Claude Messages API, a text block such as `{"type": "text", "text": "Here's the result"}` placed right after a `tool_result` block can produce an empty response with `stop_reason: "end_turn"`. The history then shows user text after every tool result, and Claude ends its turn to follow that pattern.

The user message that answers a `tool_use` block should hold only the `tool_result`, with a `tool_use_id` matching the call's `id`. In Python:

```python
messages = [
    {"role": "user", "content": "Any sourdough left?"},
    {
        "role": "assistant",
        "content": [
            {
                "type": "tool_use",
                "id": "toolu_123",
                "name": "check_stock",
                "input": {"item": "sourdough"},
            }
        ],
    },
    {
        "role": "user",
        "content": [
            {"type": "tool_result", "tool_use_id": "toolu_123", "content": "4 loaves"}
        ],
    },
]
```